A developer making a geography quiz game in Go wants the smallest working call: send Claude one question and get a response back.

In the Anthropic Go SDK that call is `client.Messages.New`. It takes a context and an `anthropic.MessageNewParams` struct, and returns a response and an error.

```go
client := anthropic.NewClient()

response, err := client.Messages.New(context.Background(), anthropic.MessageNewParams{
    Model:     "claude-opus-5-6",
    MaxTokens: 16000,
    Messages: []anthropic.MessageParam{
        anthropic.NewUserMessage(anthropic.NewTextBlock("What is the capital of France?")),
    },
})
if err != nil {
    log.Fatal(err)
}
```

`Model` holds the plain string id, here Claude Opus 5.6, the recommended default. `MaxTokens` is set to 16000. `Messages` is a slice of `anthropic.MessageParam`; the single entry is built by wrapping the question in `anthropic.NewTextBlock` and passing that to `anthropic.NewUserMessage`. The code checks `err` before touching the response. The answer then sits in `response.Content`, a list of blocks that the game loops over.